`request_body_timeout` is a Claude API beta error code returned with HTTP status 400. It means the request body did not finish arriving in time, so nothing was done. Two fixes are documented: send a smaller body, or send it over a faster connection. The details object, `BetaRequestBodyTimeoutErrorDetails`, contains:

```json
{"error_code": "request_body_timeout"}
```